**Self-test: true or false on Claude Managed Agents endpoints**

Decide on each statement about the Claude Managed Agents beta API (`anthropic-beta: managed-agents-2026-04-01`) before reading the answer.

**1. An environment archived by mistake can be restored.**
False. `POST /v1/environments/{environment_id}/archive` moves the environment to its terminal state, and no unarchive operation exists.

**2. Archiving an environment ends the sessions that already use it.**
False. Those sessions continue. The environment becomes read-only, and new sessions can no longer reference it.

**3. Deleting an environment returns status 204.**
True. DeleteEnvironment is `DELETE /v1/environments/{environment_id}`, and 204 is its response. It is a different operation from archiving, with its own verb and path.

**4. A `memory_store` left out of a session can be attached once the session exists.**
False. Memory stores attach only when the session is created. The AddResource endpoint, `POST /v1/sessions/{session_id}/resources`, handles `file` and `github_repository` resources, and self-hosted environments reject even those two.

**5. One subagent's thread is streamed from `/threads/{thread_id}/events/stream`.**
False. A session thread is the event stream of one subagent in a multiagent session, and its server-sent events path is `GET /v1/sessions/{session_id}/threads/{thread_id}/stream`. The `/events/stream` ending belongs to the session-level stream, `GET /v1/sessions/{session_id}/events/stream`.

**6. The Python and TypeScript method for that thread stream is `client.beta.sessions.threads.events.stream`.**
True. The method sits under `threads.events` even though its REST path goes directly from the thread ID to `stream`.